A music teacher named Sven tries to enter a lesson-booking app with his Claude account and hits an error. He isn't sure whom to ask.

In Sign in with Claude (beta), the message decides the next step:

- "Can't sign in to (app)": the app limits who can sign in. Switch accounts or contact the app's team.
- "(App) is in testing": only the app's test users can sign in. Contact the app's team.
- "This link has expired or was already used": start again from the app.
- "Invalid OAuth request": start again from the app, and contact its team if it keeps happening.
- "Authorization failed" or "Couldn't verify your browser": retry once from the app, then contact Claude support if it persists.

Claude support handles the Claude login and approval page. The app's team handles Sven's account, data, and bill with the app.